# Decision guide: variable or network secret in a Claude Code cloud environment

A Claude Code cloud environment, the configuration behind a cloud session, can hold a value as an environment variable or as a network secret. These questions settle which one to use.

**Can everyone who uses the environment see the value?** Environment variable values are readable by anyone who uses the environment. That suits `LOG_LEVEL=debug`. For a key that Anthropic's agent proxy can attach to a request, choose a network secret if the environment is Anthropic-hosted.

**What does a secret protect?** A network secret is an API key or token kept outside the session's VM. The agent proxy adds it to requests for the hosts you list once each request leaves the VM. Sessions can use the key, and an API that repeats it in a response lets them read it, so store a narrowly scoped one.

**Is a secret possible in your setup?** All of these must hold:

* Your plan is Pro, Max, Ultra, Team, or Enterprise.
* The environment is Anthropic-hosted. Self-hosted environments have no network secrets.
* The API accepts connections from the internet, since requests leave from Anthropic's network.
* Your organization does not use customer-managed encryption keys.

**Who adds it?** On Team and Enterprise plans, people with the Admin or User role get a shorter **Add secret** form on their own environment and must ask an Owner for a secret on a shared environment.

**Unsure which settings you need?** Claude can propose them. Select **Set up with Claude** in the **New environment** dialog and send the prefilled message, or, for an existing personal environment, ask Claude in a cloud session that uses it.